**`gem install anthropic` for Claude Managed Agents in Ruby**

The `anthropic` gem is Anthropic's Ruby SDK, and it is the library that Ruby code uses to work with Claude Managed Agents. It is installed from the command line:

```bash
gem install anthropic
```

A Ruby program then loads the SDK under the same name:

```ruby
require "anthropic"
```

After that line runs, `Anthropic::Client` is available for building a client, and Managed Agents calls such as `client.beta.agents.create` are made on that client.